"Allow once" and "Always allow" are the two choices a Claude user sees the first time one of their projects sends a message to another project. The user is asked for permission at that first message. This prompt belongs to messaging between projects, the beta that Anthropic added to Projects in the Claude apps and announced on December 22, 2026 for the Pro, Max, and Ultra plans.